Olumide runs a support chatbot built on Anthropic's Python SDK and is writing its failure handling. He wants to tell a rejection from the server apart from a network problem, and he wants to know which class sits above all the SDK's own errors.

The CLAUDE.md guide in anthropics/anthropic-sdk-python describes the error hierarchy, which is defined in `_exceptions.py`:

- `AnthropicError` is the root.
- `APIStatusError` has one subclass per status and takes its `.type` from the response body.
- `APIConnectionError` and `APITimeoutError` cover transport failures.
- Raising `RetryableError` opts a request into the retry policy.

For a status response, Olumide can catch `APIStatusError` or the subclass for a particular status and read `.type`. For transport trouble he handles `APIConnectionError` and `APITimeoutError`, and `AnthropicError` is the root class above them.